Before a three-week leave, a university department manager has a list of chores: clear out old newsletters, set up a rule for incoming invoices, turn on an away message, and decline recurring meetings. He asks IT which permissions Claude Desktop needs.

The local Microsoft 365 connector splits this work across three write scopes (Microsoft Graph permissions):

- `Mail.ReadWrite` enables creating, updating, and deleting drafts; trashing, untrashing, and deleting messages; and applying and removing categories on messages. In Claude Desktop 19.39161.0 or later, it also enables marking messages as read or unread.
- `MailboxSettings.ReadWrite` enables creating and deleting mail filters, managing categories, and configuring automatic replies.
- `Calendars.ReadWrite` enables creating, updating, deleting, and responding to calendar events.

His list touches all three, so the administrator adds them to the entry's `scope` field, keeps the standard scopes still wanted, and consents them on the app registration.